# Two Instances of One Zoom App

A Zoom App can run as two instances at the same time. The zoom-apps-sdk skill of the Zoom plugin, a partner-built Claude plugin in Anthropic's knowledge-work-plugins GitHub repository, assigns them different jobs. The main client instance, whose running context is `inMainClient`, is for settings and dashboards. The meeting instance, whose running context is `inMeeting`, is for in-meeting features.

Passing data between the two is the subject of the skill's example titled "App Instance Communication". It shows how to keep the main client and meeting instances in sync with two Zoom Apps SDK methods, `connect()` and `postMessage()`.

Three properties of this channel shape how an app uses it.

The first concerns participation. Each instance has to call `await zoomSdk.connect()` independently. A call made in the main client instance does not stand in for the call in the meeting instance, and the reverse holds as well.

The second concerns audience. A message sent with `postMessage()` is one-to-one. It passes between the app's instances and is not broadcast to all participants in the meeting.

The third concerns delivery. No queue holds messages for an instance that is absent. If the main client instance posts data while the meeting instance isn't running, that message is lost, and the same happens to a message that the meeting instance posts while the main client instance isn't running.